A university's IT group has an inventory script that lists Claude add-ons each morning. One day every call starts returning `400`, though nobody touched the code. An administrator had turned the Compliance API off.

In the Plugins API for Claude Enterprise organizations, the `read:compliance_org_data` scope grants `GET` endpoints only while the Compliance API is on. With it off, a `GET` such as `GET /v1/organizations/plugins` returns `400` when the key has `read:compliance_org_data` but neither `read:plugins` nor `read:org_audit`. The group can have the Compliance API turned back on, or switch the script to a key carrying one of those two scopes.

The symptom differs for a key with no organization of its own. Such a key gets `404` on every request while the Compliance API is off, so the developer should check which kind of key the script holds before reading the status code.